"How will it know what my job costs if I haven't explained the job properly?" asks a landlord who wants a rental unit made ready between tenants. He isn't sure which details affect the price.

The Taskrabbit MCP connector, listed on the Claude marketplace as Taskrabbit Booking Assistance, handles this through questions from Claude. When a service is available in the user's location, Claude guides the user through scoping questions, meaning questions asked to understand what the user needs. They cover things such as room count, space type and other relevant details. Claude then surfaces local pricing, which the listing describes as accurate, and connects the user with a booking link.

For the landlord, provided the service is available in his location, the order is to answer the questions about the unit, see the local price, and receive the link to book.